**Will a mid-session model switch be lost when a Claude Code background session restarts?**

Suppose you run `/model` or `/effort` inside a Claude Code background session, leave, and come back after its process has been stopped and started again. Your new choice is still in effect. The same holds for the session's permission mode, its originally selected model and effort, and its configuration flags. The component doing the stopping and restarting is the supervisor, the process that hosts the sessions shown in agent view (`claude agents`, a research preview feature).